The session management functions of the Claude Agent SDK (Python `claude-agent-sdk` v0.1.51 and later) cover the main operations on stored conversations, which the SDK calls sessions. They list a project's past sessions with pagination and with metadata such as branch, title and last-modified time. They also read a stored session's messages, rename, tag and filter sessions so that users can organize their history, and fork a session at any point in the conversation.